Renaming path rules on a proxy or firewall is the wrong move when you upgrade self-hosted Claude Managed Agents from 0.16.0 or earlier, because two prefixes are in use afterward. A rename would take away the rules that the console on your server and old sandboxes rely on. Duplicate each rule instead: one copy matches `/cma-server/`, which the new release calls, and the original keeps matching `/cma-onprem/`.